**Sanity-testing a system prompt before it ships**

*I wrote the prompt for our ticket-triage bot and I'm too close to it to judge. Is there a low-tech way to catch confusing parts before I send it to Claude?*

Borrow a person. Find a colleague who has minimal context on the triage task, give them the prompt, and ask them to follow it. If they would be confused, Claude will be too. The colleague's lack of background is the important condition, since the test is about what the prompt conveys to a reader who doesn't already know the job. Rewrite the parts that puzzled them in clearer, more explicit terms. Anthropic calls this the key test for clear and direct prompting, and it applies to current Claude models, including Claude 4.6 and later models and Claude Haiku 4.5.